`CONTEXT_MANAGEMENT_2025_06_27`, a constant on `AnthropicBeta` in the Anthropic Java SDK, is the beta header for context editing on the Claude API. Context editing is a beta feature, so the request is built with the beta `MessageCreateParams` class and sent via `client.beta()`.

```java
import com.anthropic.client.AnthropicClient;
import com.anthropic.client.okhttp.AnthropicOkHttpClient;
import com.anthropic.models.beta.AnthropicBeta;
import com.anthropic.models.beta.messages.BetaMessage;
import com.anthropic.models.beta.messages.MessageCreateParams;
import com.anthropic.models.messages.Model;

AnthropicClient client = AnthropicOkHttpClient.fromEnv();

BetaMessage message = client.beta().messages().create(
    MessageCreateParams.builder()
        .model(Model.CLAUDE_OPUS_5_6)
        .maxTokens(1024L)
        .addBeta(AnthropicBeta.CONTEXT_MANAGEMENT_2025_06_27)
        .addUserMessage("Hello, Claude")
        .build());
```